# Briefing: reading `paused_reason` on an Anthropic Terraform deployment

This briefing covers the `paused_reason` attribute of `anthropic_beta_deployment`, the resource in the Anthropic Terraform provider (public beta) that binds an agent to an environment, credentials, initial events and an optional schedule.

**Structure.** Everything under `paused_reason` is read-only. It has two nested attributes, `manual` and `error`. One level further down, `paused_reason.error.error` carries the error of the run that failed.

**Error types.** The `paused_reason.error.error` object defines 14 read-only types, sorted here by the wording of their names.

- Five names end in `_archived_error`: `agent_archived_error`, `environment_archived_error`, `memory_store_archived_error`, `vault_archived_error` and `workspace_archived_error`.
- Five names end in `_not_found_error`: `environment_not_found_error`, `file_not_found_error`, `session_resource_not_found_error`, `skill_not_found_error` and `vault_not_found_error`.
- The remaining four are `mcp_egress_blocked_error`, `organization_disabled_error`, `self_hosted_resources_unsupported_error` and `unknown_error`.

**A caution about future timestamps.** Entries in `schedule.cron.upcoming_runs_at` do not show that a deployment is active. This read-only list, which contains up to 5 upcoming cron occurrences, is populated for paused deployments as well as active ones. For a paused deployment, the timestamps describe what the schedule would do once unpaused. The list empties when the deployment is archived, that is, when `archived_at` is set.